"What numbers do I start with?" asks a developer sketching an agent that compares bicycle components across dozens of supplier spec sheets using parallel helpers. He needs a model, turn limits, timeouts and somewhere to keep a journal file.

Anthropic's orchestration mode example, a session-level multiagent switch built on the Claude API, is one Python file whose setup supplies a reference set:

```python
import os

import anthropic

client = anthropic.Anthropic()

MODEL = "claude-opus-5-6"
REQUEST_TIMEOUT_SECONDS = 600
BASH_TIMEOUT_SECONDS = 60
TOOL_RESULT_MAX_CHARS = 8000
DOC_TEST_MODE = bool(os.environ.get("DOC_TEST_MODE"))
MAX_SUBAGENT_TURNS = 1 if DOC_TEST_MODE else 15
MAX_MAIN_TURNS = 1 if DOC_TEST_MODE else 30
JOURNAL_PATH = os.environ.get("ORCH_JOURNAL") or "orchestration_journal.json"
```

In an ordinary run, with `DOC_TEST_MODE` unset, the main loop gets 30 turns and each subagent gets 15. The request timeout is 600 seconds, the bash timeout is 60, and tool results are held to 8000 characters. Setting the `ORCH_JOURNAL` environment variable moves the journal; otherwise it is `orchestration_journal.json`.